Company-wide vision docs, plans for the coming quarter or half, and pieces written by critical executives are the kinds of documents worth linking in a company newsletter. Two conditions apply: the document was published within the last week or two, and it attracted a lot of attention. The suggestion comes from company-newsletter.md, which guides Claude as part of the internal-comms skill in Anthropic's anthropics/skills GitHub repository.